**Confirming that an agent entered plan mode (TypeScript Agent SDK)**

An app built with the Claude TypeScript Agent SDK gets a short confirmation when the agent enters plan mode. That confirmation is one string, `message`, and nothing else accompanies it in the result. Code that wants to surface the switch to a user can print that string. The object is typed `EnterPlanModeOutput`, and it comes from the tool named `EnterPlanMode`.

```typescript
function showConfirmation(output: { message: string }) {
  console.log(output.message);
}
```